**Q: New to logic, so checking myself: shrinking the domain weakens a "for all" statement but strengthens a "there exists" statement. Correct?**

Correct, and Pattern 58 of the math-olympiad plugin's verifier_patterns.md, "Quantifier direction on domain size", lays out both halves. The statement "∀ S ∈ D, φ(S)" says that φ holds for every S in the domain D. Over a smaller D it is weaker, because shrinking drops requirements and leaves fewer obligations. The statement "∃ S ∈ D, φ(S)" says that φ holds for some S in D. Over a smaller D it is stronger, because shrinking drops witnesses and leaves fewer candidates. The pattern exists to catch backwards strength claims, which swap these two cases.